**Which MCP tunnel maintenance tasks need a container restart: token rotation, cert renewal, or both?**

Only token rotation. For a Docker Compose deployment of MCP tunnels on Claude Platform (research preview), rotating the tunnel token ends with setting the new `TUNNEL_TOKEN` and restarting cloudflared from `mcp-tunnel/`:

```bash
docker compose up -d cloudflared
```

Renewing the server certificate needs no restart. The proxy polls the file named by `tls.cert_file` in its configuration and reloads the certificate automatically. This holds in both flows: with programmatic access, where the setup component's `renew-cert` command does the renewal, and in the manual flow, where you sign a replacement `data/tls.crt` with `openssl` and your existing CA.